**Database user is named `team:cma`. Problem for the upgrade?**

*Our naming scheme puts a colon in database usernames. We also supply the password through `PGPASSWORD`. I'd heard connection string checks only hit very old self-hosted Claude Managed Agents installs, so can we skip this?*

These rules hold whichever release you upgrade from. The server starts only if the username has no `:` in it, so `team:cma` has to give way to a name without a colon.

Your password setup is fine. The password may appear in three places: after the username in a URL, in the `password` key, or in `PGPASSWORD`. Check that no string has `password=` inside another value, because that also keeps the server from starting.